Nimbus Land's Claude marketplace listing describes how the plugin controls access. Every call is checked against two things: the access the user approved and the user's role in their organization. Tools that only read information are marked as read-only, while tools that change things ask first, according to the listing.